**Handling an unfinished turn that cannot be resumed**

Client code should check whether a response carries a resumption token before trying to continue from it, because some responses stop without one. If the context window is full, the fix is to shorten the conversation and start again. Starting again means sending the request with no token, leaving out the turn's blocks, and removing the turn's output from the display. Resumable Messages, in beta on the Claude API with the `resumption-2026-10-08` header, calls these cases stops with no token.